# Decision Guide: Which Zero Trust Tier Fits an AI Agent Deployment?

In "Zero Trust for AI Agents", Anthropic sorts its security guidance into three capability tiers: Foundation, Enterprise and Advanced. The questions below help an organization choose its target.

**1. Are the stakes unusually high?**
Answer yes if the organization works in a highly regulated industry, supports national security applications, would suffer severe operational or financial consequences from a breach, or has sophisticated adversaries in its threat model. In those cases Advanced is the baseline. For most other organizations, Advanced is aspirational and goes beyond what they need day to day.

**2. Does the organization operate at significant scale?**
If so, Enterprise is the target maturity level, and it is where Anthropic says most organizations should aim. This tier deepens the Foundation controls to cope with larger teams, several agentic deployments, and environments in which one compromise has meaningful business impact. Most organizations will find that Enterprise controls satisfy their risk tolerance.

**3. Is this a smaller deployment or a first implementation?**
Foundation is the minimum viable security for that situation and the entry point into Zero Trust practice for agents. Depending on size and needs, it might meet an organization's risk tolerance by itself. Anthropic cautions that for most, it will satisfy the risk requirements only of small businesses and teams.

**What happens when the answer changes?**
Earlier work carries forward, because each tier is built on the previous one. A team that starts at Foundation and later needs Enterprise gets there by strengthening its existing controls rather than swapping them out.